Reviewing a pull request for a tenant-maintenance bot, an engineer stops at a line full of colons and can't tell which word is the thing being fetched and which is the verb.

Every command of the Anthropic CLI (`ant`) follows one pattern:

```
ant <resource>[:<subresource>] <action> [flags]
```

The resource comes first. An optional subresource is attached to it with a colon, then a space separates the action, and flags come last. The line under review is:

```sh
ant beta:sessions:events list --session-id session_01...
```

`sessions` is the resource, and `beta:` marks it as a beta one. `events` is its subresource, `list` is the action, and `--session-id` is a flag that names the session. A command with no subresource is shorter: in `ant models list`, the resource is `models` and the action is again `list`.